**I was reading the conduct rules in anthropics/claude-code-playground and noticed the penalties step up from a correction to a permanent ban. Someone told me that idea came from Mozilla. Is that right?**

Yes. In the Code of Conduct of Anthropic's anthropics/claude-code-playground repository, those steps are called the Community Impact Guidelines, and the document says they were inspired by Mozilla's code of conduct enforcement ladder, linked at https://github.com/mozilla/diversity. Community leaders follow the guidelines when deciding consequences for a violation, and there are four levels: Correction, Warning, Temporary Ban and Permanent Ban. The credit to Mozilla covers these guidelines specifically, while the Code of Conduct as a whole is adapted from the Contributor Covenant, version 2.1.